**`includeHookEvents` option**

`includeHookEvents` was added as an option in version 0.2.89 of the Claude Agent SDK for TypeScript. It enables hook lifecycle messages, and it does so for all hook event types. Three messages make up the lifecycle that the option turns on: `hook_started`, `hook_progress` and `hook_response`, which cover a hook's start, progress and response.